A publisher's fact-checking agent relies on Claude Fable 5.1 and sometimes chases side leads until it runs out of room, leaving no summary. The editors want it to wind down and report what it found. Task budgets fit: this beta Messages API feature hands Claude a token allowance in `output_config.task_budget`, sent with the `task-budgets-2026-03-13` header, so it can finish gracefully as the count drops. The allowance is advisory and not enforced. Claude Fable 5.2, Claude Fable 5.1 and Claude Fable 5 all accept it on the Claude API, Claude Platform on AWS, both Claude Models on Google Cloud offerings (Anthropic managed and Google managed) and Microsoft Foundry (hosted on Anthropic). The exception is Microsoft Foundry (hosted on Azure), whose task budget list contains no Fable model.